**Design note: SSH, WSL and network limits for Code sessions in Claude Desktop**

An administrator planning Code sessions on SSH hosts or WSL in November 2026 had several managed keys to weigh together.

*Downloads.* The beta key `remoteFileDownloads` controls file downloads from SSH hosts and WSL. Its unset behavior loosened in v6.6395.0 (2026-11-17) to permit everything except blocked file types. The value stayed `limited` under device policy for the app, a configuration server, the Admin Console or managed Claude Code settings. A file installed by script gave no such default, so `limited` had to be written into it.

*Folders.* The same release changed how `allowedWorkspaceFolders` behaved over SSH to Linux and Mac hosts. File work in the folders a session started with carried on while the app was away, and a tighter list reached a running session only after the app returned. In local Code sessions, the Read tool gained access to a long tool result that its own session had saved outside the listed folders.

*A first device profile.* As of v5.11492.0 (2026-11-12), a computer's first profile blocked WSL sessions until `disableWslSessions` was set to `false` machine-wide. On macOS and Linux, where settings had been made in Setup, Code's shell commands also lost network access until `coworkEgressAllowedHosts` was set. When the profile left Setup's settings in place, the key had to be set in Setup, because a value in the profile would replace those settings.

*A side effect of that list.* From v6.6395.0, with `builtinBrowserEnabled` off, setting `coworkEgressAllowedHosts` to anything other than `*` restricted Code-tab preview pages to the listed hosts plus loopback addresses. This held for an empty list too, and an unset list had no such effect.